**My export matches on `product_surface` equal to `cowork`. That catches all Cowork activity in Claude's Compliance API, right?**

It catches only part of it. Cowork is split across the two session endpoint families by where the session runs:

- Cowork in Claude Desktop on the user's machine is a local session. It comes from `/v1/compliance/apps/sessions/local` with `product_surface` `cowork`.
- Cowork in the cloud, in Anthropic-managed environments, is a remote session. It comes from `/v1/compliance/apps/sessions/remote` with `product_surface` `cowork_remote`. This group includes sessions started on claude.ai web or mobile and cloud runs of Cowork scheduled tasks.

A full Cowork export therefore queries both families and accepts both values. Coverage is stable for local and remote Cowork sessions alike. The endpoints are available only to Claude Enterprise organizations.